A translation prompt for Claude should name two languages, the one being translated from and the one being translated into. An example for German and Korean is:

```
Translate the user's message from German to Korean. Respond with only the translation.
```

The first sentence identifies both ends of the translation. The second asks Claude to return the translated text and nothing else. Translation of this kind uses Claude's multilingual support, which is available on every Claude model.